H.264 carries the video, VP8 serves as the fallback, and Opus handles the audio when a Zoom meeting is embedded in a web application. Real-time communication runs over WebRTC, with optimizations for three things: adaptive bitrate, low-latency audio, and HD video (720p/1080p). The Zoom plugin's Meeting SDK web reference gives this codec list and these optimizations for the Zoom Meeting SDK for Web.